# Approving a dynamic workflow run in Claude Code

A dynamic workflow is a JavaScript script, written by Claude, that orchestrates many subagents while a runtime executes it in the background. The feature is available on all paid plans (on Pro, enable it from the Dynamic workflows row in `/config`), with Anthropic API access, and on Amazon Bedrock, Google Cloud's Agent Platform, and Microsoft Foundry.

## The CLI prompt

Before a run starts, the Claude Code CLI can show the planned phases together with four choices:

| Option | Effect |
| :- | :- |
| **Yes, run it** | Starts the run |
| **Yes, and don't ask again for `<name>` in `<path>`** | Starts the run and skips this prompt for this workflow in this project from now on |
| **View raw script** | Shows the script so you can read it before deciding |
| **No** | Cancels |

`Ctrl+G` opens the script in your editor. While **Yes, run it** or **No** is selected, `Tab` lets you attach a comment to the answer. The "don't ask again" choice appears only for a bundled, saved, or plugin workflow run by name. A script Claude wrote for the current task doesn't get it.

## When the prompt appears

The permission mode decides. Manual and accept edits modes ask on every run, except for a workflow already marked "don't ask again" in that project. Auto mode asks on the first launch only: any **Yes** is stored as consent in your user settings, and later launches go ahead unprompted. With ultracode on, the setting under which Claude plans workflows automatically, auto mode omits the prompt altogether. Bypass permissions mode starts the run immediately.

## The Desktop app

Desktop users approve from a card showing the workflow name, and the progress view appears in the Background tasks side pane.